One page is enough for a developer who wants links both to material for learning to build with Claude and to documentation formats optimized for an AI model to ingest. It points to lessons, code samples, deployable applications, production guides and a glossary, and also to llms.txt and a concise API primer for Claude. Claude Platform titles this page "Additional resources" and serves it at https://platform.claude.com/docs/en/about-claude/additional-resources.